**Choosing what to roll back in Claude Code**

Files and chat history can be reverted separately in Claude Code. If Claude's edits were wrong but the discussion is worth keeping, revert only the files with "Restore code". If only the chat should go back, pick "Restore conversation". To return both to the same earlier point, choose "Restore code and conversation". All three are entries in the rewind menu, which works from the checkpoints that each user prompt creates.